# Resource AS Client Private Key (MCP Inspector)

**Resource AS Client Private Key** (`oauth.clientPrivateKey`) controls how the MCP Inspector authenticates as a client in enterprise-managed authorization, at the step where it redeems an ID-JAG (the credential obtained from an enterprise IdP sign-in) at the resource authorization server. The value is a PKCS#8 PEM or a private JWK. With it set, the redemption uses `private_key_jwt` (RFC 7523) and no client secret is sent. Without it, the Inspector uses a configured client secret, and with neither one the client is public. The key is a secret and is kept in the secret store like a client secret.